**Before and after Claude Cowork: Airtree's reported results**

The figures below come from Jackie Vullinghs, Partner at the venture capital firm Airtree, in a Q&A with Anthropic. They are the firm's own reports.

| Task | Team | Before | With Claude Cowork |
|---|---|---|---|
| Market and competitor research | Investment | Two days | Minutes |
| Board meeting summary | Investment | 30 minutes | Two minutes |
| Pre-meeting research | Investment | An hour a day | Minutes |
| Reporting | Marketing | Not stated | Two hours a month saved |

**Why the earlier work was slow.** Access to information was not the issue, Vullinghs said. The trouble was that it was spread over Google Workspace, Slack, Notion, Affinity, Sigma, Webflow, Typeform and Canva. The firm had made ad-hoc dashboards, opened new Slack channels and consolidated its reporting, and it still found cross-platform data pulling and synthesis slow, fragmented and inefficient.

**How marketing gets its saving.** The team hands Cowork CSVs of results from its platforms. These are used to populate the reporting dashboard and to share a summary of key insights, such as month-over-month comparisons, for the team to discuss.

**What changed in founder meetings.** Airtree meets thousands of companies every year. Its company research Skill, one of the Skills the firm built to automate routine tasks in Cowork, means investors can go deep from the very first conversation with a founder instead of spending it on introductions. Vullinghs drew a distinction here: Cowork has not changed what Airtree does, but it has changed what the firm can do with the time it gives back.